**What should my `oauth_exchange` callback return to a self-hosted Claude Managed Agents server? And can I share one token across all sessions?**

The callback, which supplies the signed assertion that the server uses to get a short-lived model gateway token, replies with status `200` and a body like this:

```json
{ "assertion": "<signed JWT>", "reuse": "session" }
```

Sharing is controlled by `reuse`. The default value, `session`, restricts the token to the session named in the request, which is the right fit when the token names one user. The value `deployment` lets sessions share the token. Return `deployment` only if the token names your organization and no individual person. If your tokens identify a user, stay with `session`.